Day one of a new homework-help product: the developer wants a single Terraform run on Claude Platform on AWS to create a workspace and point the Anthropic provider at it. He also assumes that naming a workspace fences his cloud credentials in. Both ideas need adjusting.

On Claude Platform on AWS and on Claude Models on Google Cloud (Anthropic managed), the provider block's `workspace_id` names the workspace that the provider acts in, and it stands in for the `organization_id` that the Claude API requires. That workspace has to exist before `terraform plan` runs, so he needs it in place first and then puts its ID in the block.

As for the fence, `workspace_id` doesn't limit access. The cloud's IAM determines what his cloud credentials can reach, so restrictions for the homework app belong in IAM.